Tomás, a freelance landscape designer, has hooked up only his accounting software to Claude so far. He wonders whether a weekly summary is worth requesting yet, and he distrusts any figure that he can't trace back.

The /monday-brief skill in the Claude for Small Business plugin addresses both worries. It has Claude write one section of the brief for each connected tool. A single tool produces a single section, so Tomás gets a section drawn from accounting right away. When he later connects a calendar or a CRM, each addition fills in another section. The skill also notes which tools it read from. If a cash figure looks odd, he can see where it came from, open that tool and verify the number there.